**Foundry endpoint for Claude token counts?**

On Microsoft Foundry, send a POST request to:

```
https://$ANTHROPIC_FOUNDRY_RESOURCE.services.ai.azure.com/anthropic/v1/messages/count_tokens
```

`$ANTHROPIC_FOUNDRY_RESOURCE` stands for your Foundry resource name, which forms the subdomain in front of `services.ai.azure.com`. Note the `/anthropic` segment at the start of the path: it comes before `/v1/messages/count_tokens`, so the path is one segment longer than the one used at `api.anthropic.com`. This address serves Claude's Token Count API, which counts the tokens in a Message, including tools, images and documents, without creating the Message. Put the model, for example `claude-opus-5-5`, and your `messages` in the JSON body, and authenticate with the header `api-key: $ANTHROPIC_FOUNDRY_API_KEY`.